Say a Claude API request fails with a 400 whose message begins `messages.3.content.0` and reports an invalid thinking block `signature`, bound to a different conversation. To recover without the beta `block_binding` option, an application deletes the block at that position, then every thinking or redacted thinking block that comes after it in `messages.3` and in `messages.4` onward. It resends the request and keeps those blocks out of the history from then on. The content types to strip are `thinking` and `redacted_thinking`.